The JSON format is the machine-readable response option for tools described in the Python MCP Server Implementation Guide, a reference file of Anthropic's mcp-builder skill. According to the guide, a tool responding in JSON should return complete, structured data suitable for programmatic processing. It should include all available fields and metadata, and its field names and types should be consistent. The Markdown format, the guide's human-readable option, differs on metadata, since it omits the verbose parts.